Smart Reports MCP (beta), where it is turned on in a Claude Enterprise organization, lets a member ask Claude about usage and spend across the whole organization. The member's custom role must have the Analytics admin permission set to "Can view." Questions about individual sessions are possible too, but only if an owner allows them. Getting answers broken down by group takes one more grant: the role needs permission to view Identity & Access.